An IT trainer at a university is writing a setup handout for students who rely on screen readers and want to use Claude Code. His students configure their tools differently: some type options at the command line, some set variables in their shell, and some prefer to edit settings. He needs to know which routes he can list.

Claude Code's screen reader mode, an opt-in mode that renders the CLI interface as plain text, can be turned on in any of three ways, so the handout can offer all of them:

1. A command-line flag: `claude --ax-screen-reader`
2. An environment variable: `CLAUDE_AX_SCREEN_READER=1`
3. A setting: `"axScreenReader": true`

Each student needs only one of the three. Because the mode is opt-in, a student who wants plain-text rendering has to choose one and apply it.